**I keep going back and forth with Claude over spacing and colors for a component, and describing it in words is wearing me out. Does the Playground plugin have anything aimed at that?**

It does. Anthropic's Playground plugin includes a template called `design-playground`, which is for visual design decisions. The areas listed for it are components, layouts, spacing, color and typography, so spacing and color choices for a component fall within it. Like any playground from the plugin, the result is a self-contained HTML file with interactive controls on one side, a live preview on the other, and a prompt output at the bottom. You adjust the controls, look at the preview, and then copy the generated prompt back into Claude.